Refactors, migrations and feature requests are coding jobs that can be carried out end to end by an autonomous system, as can code review and documentation. Doing so means analyzing a codebase, deciding what to do and executing the task while humans intervene only minimally. Anthropic's case study on Factory credits these abilities to Factory's Droids, the company's Claude-powered systems.